**Q: Who can manage Claude Tag access bundles? Owners only?**

It depends on the plan. An access bundle is a named set of connections, repository grants, domains, plugins and instructions that determines what Claude Tag (Claude working in your Slack channels) can touch. On a Team plan, access bundles are Owner-only. An Enterprise plan adds two exceptions:

- A Claude Tag admin, meaning a member whose custom role has the `Claude Tag Admin` permission, can manage access bundles.
- A channel manager can create an access bundle for their assigned channel.

Pairing the Slack workspace is a separate matter and stays with an Owner or Primary Owner on both plans.